After a household's move is finished, a moving-company coordination app has no further use for the tool logins it set up for that job. The developer has been marking them "done" in her own database and wants to retire them on the platform side as well.

Those logins live in a vault, the Claude Managed Agents container for credentials, and a vault can be archived. The Go SDK method is `client.Beta.Vaults.Archive`:

```go
_, err = client.Beta.Vaults.Archive(ctx, vault.ID, anthropic.BetaVaultArchiveParams{})
if err != nil {
    panic(err)
}
```

The call has three arguments: the context, the vault's ID and a params struct. That last argument, `anthropic.BetaVaultArchiveParams{}`, is passed with no fields set. The ID is the one on the vault that `client.Beta.Vaults.New` returned. This example discards the first return value and checks only the error.